**Q: How does a research-start response end, and who chooses the next move?**

The research-start skill, in the legal-clinic plugin of Anthropic's claude-for-legal repository, tells Claude to close with the next-steps decision tree defined under `## Outputs` in CLAUDE.md, the plugin's configuration file. The tree has five default branches: draft the X, escalate, get more facts, watch and wait, and something else. Claude is told to customize the options to what the skill just produced, because those five are "a starting point, not a lock-in." The choice belongs to a person; in the skill's words, "The tree is the output; the lawyer picks."